**Deciding what each round may edit**

Every round of iterating on a Claude app against a fixed eval edits something, so the loop needs to know in advance what that something can be. One team may want only tool descriptions rewritten. Another may allow changes to the agent loop or harness code, the system prompt, or a skill or instruction file. A third may want the model swapped or `effort`, `thinking` and `max_tokens` tuned, or may permit everything. The `/claude-api hillclimb` workflow asks this before round one and records the answer as the hill-climb's scope.